An out-of-date local Homebrew cask index causes two Claude Code problems. Homebrew may install an older Claude Code version than you were expecting, and the stale index is usually why. Or, if your copy of the index predates the cask's publication, Homebrew can't find the cask at all and prints `Error: Cask 'claude-code' is unavailable: No Cask with this name exists`. To bring the index up to date, run `brew update`, then install again:

```bash
brew update
brew install --cask claude-code
```